An IT administrator at a publishing house is asked which systems Claude should be able to read before it drafts the weekly all-staff recap. She needs a list of where it would look for material.

The list appears in the company newsletter guide of the internal-comms skill, in Anthropic's anthropics/skills GitHub repository. The guide names five places: Slack, email, calendar, documents and external press. External press means references to articles or press that the company received over the past week.

The instruction is conditional. The guide tells Claude to try to use these tools if it has access to them, since the newsletter summarizes the company's past week or month and ideally links to relevant messages and documents. The administrator can compare the five names with what Claude can currently reach at her company.